One retention policy spans the first-party Claude API and two cloud offerings where Anthropic processes the data. On those two offerings, zero data retention (ZDR) can be requested from an Anthropic account representative. Amazon Bedrock and Claude Models on Google Cloud (Google managed) are not the ones meant, since the cloud provider is the data processor there. The two that share the Claude API's policy are Claude Models on Google Cloud (Anthropic managed) and Claude Platform on AWS.